**From text chat to voice: the model carries over**

The most recent model a person used while typing to Claude determines the model that answers when that person begins speaking. For example, a paid-plan user whose last text chat was with Claude Sonnet begins a spoken conversation on Claude Sonnet. This starting rule belongs to Claude's voice mode, as set out in Anthropic's beta update of July 23, 2026.